**Q: My deployment of the Claude Gateway Terraform example has no public URL. I'm guessing that's deliberate rather than something I broke?**

Your guess is correct. In the Cloud Run example in the anthropics/claude-code repository (`examples/gateway/gcp/terraform/`), the `ingress` variable defaults to internal-only, which gives the service no public URL. The reason lies with the client: Claude Code's `/login` only accepts gateway hosts on private addresses, so public ingress cannot serve clients.

One practical consequence is that the two-pass OAuth bootstrap has to be completed from inside the VPC, or from a corporate network connected through Private Service Connect (PSC).